**Q: I found `startVideoCanvasPreview` in the Zoom Video SDK for Windows. I was going to use it to display everyone in the session. Good plan?**

No, because the Zoom plugin's Windows Video SDK skill describes this video preview option as for self video only. It belongs to `IZoomVideoSDKVideoHelper`, which you get from `sdk->getVideoHelper()`. Calling `startVideo()` starts transmitting your video, and `startVideoCanvasPreview(selfVideoHwnd, aspect, resolution)` renders the preview of your own camera into the window you pass:

```cpp
IZoomVideoSDKVideoHelper* videoHelper = sdk->getVideoHelper();
videoHelper->startVideo();  // Start transmission

// For preview rendering
videoHelper->startVideoCanvasPreview(selfVideoHwnd, aspect, resolution);
```

For the other participants, the skill recommends the Canvas API: call `subscribeWithView` on the canvas that each remote user's `GetVideoCanvas()` returns.